One client insists on terms that differ from the positions a commercial lawyer normally takes, and she needs to record the exception without changing her defaults for everyone else. The matter-workspace skill of the ai-governance-legal plugin (in Anthropic's claude-for-legal repository) gives each engagement a `matter.md` file with a section called "Matter-specific overrides". It records any deviation from the practice-level playbook that applies to this matter and only this matter.

The template's sample entries cover a limitation-of-liability (LoL) cap, tone and governing law:

```markdown
- [e.g., "LoL cap: client requires 24 months, not house standard 12."]
- [e.g., "Tone: relationship-preserving — counterparty is a strategic partner."]
- [e.g., "Governing law: must be English law, not Delaware."]
```

The intake interview for `/ai-governance-legal:matter-workspace new <slug>` asks about these overrides before `matter.md` is written.